A team hosting its Claude Code plugin marketplace on Azure DevOps or AWS CodeCommit may have a repository address that does not end in `.git`. Addresses of that form became usable as marketplace sources on March 10, 2026. The support for suffix-free marketplace git URLs shipped in Claude Code version 2.1.72.